A game studio's technical director wants quicker responses from Claude Opus 5.5 in an internal coding tool, and the studio reaches Claude through Google Cloud. Before approving the change, he needs to know whether a faster option is open to them and what it costs.

Fast Mode on Claude Opus 5.5, a mode that prioritizes speed, is generally available for customers using Claude Models on Google Cloud (Anthropic managed), the Google Cloud offering that Anthropic operates. Anthropic's announcement of October 22, 2026 gave the price as $8 per million input tokens and $40 per million output tokens.

At those rates, a workload of 2 million input tokens and 1 million output tokens comes to $16 plus $40, or $56. Billing for the Anthropic managed offering is through a single Google Cloud invoice.